Fatima has installed many plugins and skills for her team's tooling, and the lists in Claude Code now run past the bottom of the panel. Reaching an entry near the end takes a long run of key presses.

In Claude Code's fullscreen rendering (a research preview), list panels such as `/skills`, `/mcp`, and the Installed list in `/plugin` show a scrollbar beside a list with more rows than fit, while her pointer is over it. She can click the track to jump to that point or drag the thumb. This needs v2.1.281 or later.

Version 2.1.286 or later is required for two further controls. Where the bar has `↑` and `↓` arrows, a click scrolls one row and holding keeps scrolling. Clicking the `↑ N more` or `↓ N more` row jumps to that end without choosing an option.